Case files are the only form in which Safety Cases arrive for Enterprise Frontier Safeguards (EFS) on Amazon Bedrock. When automated review finds possible misuse, a Case file listing the flagged transcripts appears in the storage bucket under `review-cases/`. Whoever holds the bucket reads the transcripts, investigates, and saves a response as `review-responses/CASE_ID.json` within 7 calendar days of the Case's arrival, with the Case's ID as `CASE_ID`.